**Q: My Claude Code session on a self-hosted runner uses several repos. If a branch in one of them gets deleted, does the whole session fail?**

It depends on how the session uses that repository. For the source that the session pushes results to, a deleted branch fails the session. For a git source the session only reads from, the runner skips it and continues on the remaining sources. There is one exception to skipping: if it would leave the session with no repository at all, the runner fails the session. Before v2.1.228, a session in that situation started in an empty directory instead. Self-hosted environments, which run Claude Code cloud sessions on runners you deploy in your network, are in public beta on Team and Enterprise plans.